**Sending a typed comment or reply on a Claude deck or design**

Once you have typed feedback on a Claude Slides deck or a Claude Design design, you can send it without leaving the keyboard. The same keys work whether the text is a first comment or a reply to an existing one. A new comment opens as soon as it is posted, and your typing position moves to its reply field. Mac users have two shortcuts for posting: Return or Cmd+Return. On Windows, the pair is Enter or Ctrl+Enter. People with view-only access can't add comments.